Gaspard, a workspace administrator, gets two questions from a department head: which Claude projects can everyone in the organization see, and which ones have people already thrown away? So far he has been messaging project owners one by one.

Both answers are in the response of the Compliance API's List projects endpoint, `GET /v1/compliance/apps/projects`. When a project's `is_private` field is false, the project is visible to all organization members. When it is true, only the creator and specified collaborators can access it. The `deleted_at` field holds the timestamp at which an end user deleted the project, and it is null otherwise.

One exception matters for his report. Projects whose `is_coordinated` field is true, meaning their conversations are remote sessions, always show `is_private` as true and `deleted_at` as null.